**Steps to allow another email domain in a Claude organization**

Allowing member addresses from an additional domain takes an Owner four steps on a Claude Team or Enterprise plan. The procedure is for organizations that do not use domain capture.

1. Under Domains, click "Add or edit domains."
2. Type the domain into the window that opens.
3. Add it with the "+" button.
4. Finish by clicking "Save."

The window in step 2 is the modal titled "Update organization email domains."